`response.usage` logging records the token usage that comes back with Claude API responses. For an application that does not yet log usage, adding it is a free win in its own right, meaning a change that does not lower output quality, and it is applied as its own diff. Once in place, `response.usage` logging is the channel through which every later cost change gets measured when the usage and cost reports are not available.